**I'm new to this. What does `aud_tenant` mean on a `wag` credential? Doesn't my issuer URL already tell the server who I am?**

The issuer identifies your organization, but it stays identical across all your accounts. One authorization server frequently hosts many accounts, so the issuer alone can't say which of yours a token is for.

That gap is what `aud_tenant` fills in workload authorization grants, a beta feature of Claude Managed Agents. The name abbreviates "audience tenant." The audience is the authorization server receiving the grant, and the tenant is your account there, such as `acme-prod`. With that identifier, the server can issue a token for the right account. The field is optional; set it when the server requires one.